Questions such as why a player lost, where the player went wrong or which moves were blunders are among the cases that one Claude plugin component is described as covering. So is a request to review or analyze a finished chess game supplied as a score sheet, a pasted move list or a PGN, each a way of handing over the game. That component is chess-analysis, included in the Chess Analysis plugin on the Claude marketplace.